**Collecting an API key or password from a Claude user**

An API key typed into an elicitation form in a Claude chat conversation stays visible on screen, because Claude doesn't mask the fields. Putting a secret in a form also breaks the Model Context Protocol (MCP) specification, which forbids it. Elicitation, the MCP feature for asking the person for input during a tool call, offers a second kind of request that the person opens in a browser. A remote server on specification version 2026-07-28 that needs a password, API key or other secret should send that kind, a link request.